Thousands of scanned utility bills reach a bookkeeping app each hour. The developer needs the account number and total from each one, and a script already confirms that line items add up to the total. He is unsure which Claude model to begin with.

On Claude Platform, the newest models Anthropic measured for cost optimization run, from lowest to highest cost and capability:

1. Claude Haiku 5.5
2. Claude Sonnet 5.5
3. Claude Opus 5.5
4. Claude Fable 5.2, the frontier model

High-volume work with outputs you can check is the case for trying Claude Haiku 5.5 first, and the bill extraction meets both conditions. If quality falls short, he restores effort if he lowered it. Otherwise he tries the next tier up, Claude Sonnet 5.5, at its default effort.